Imagine a pipeline reads a Bundle's plugins, an admin then adds another one in claude.ai, and the pipeline sends back the list it read earlier. The admin's plugin disappears from the Bundle because it was left out. Had the list been empty, every plugin would have gone. This whole-list replacement is how the update operation works for Claude Tag Bundle plugins in Slack, under the beta Claude Tag API for Claude Enterprise organizations.